`mcp-tunnel` is the install name that certificate authority (CA) replacement commands for a Claude Enterprise MCP tunnel assume on Helm, along with the file `values.yaml`. An install with a different name puts that name in place of `mcp-tunnel` in every step and command. On Docker Compose, commands run in the install's deployment directory. Argo CD and `kubectl apply` installs, Kustomize included, follow the Helm instructions wherever their tool has none of its own. These defaults hold unless a step says otherwise.